**`allowManagedMcpServersOnly`**

`allowManagedMcpServersOnly` decides how firm a Claude Code MCP allowlist is. Combined with `allowedMcpServers`, the value `allowManagedMcpServersOnly: true` produces the "approved catalog" pattern: users add whichever approved servers they want, and anything else is blocked. When `allowedMcpServers` is set without `allowManagedMcpServersOnly`, the result is only a "soft allowlist," which users can broaden in their own settings.